"TTFT" expands to time to first token, but in Claude API latency work the label alone does not say what was timed. One meaning is the first token of any kind, thinking included. Another, used by many people, is the first output after thinking, which is also called time to first visible output. Reading the application's timing code or its logs shows which of the two a given number represents.